To get a prototype running, a developer at a museum network pasted a Claude credential into a config file and is about to commit it. The prototype reads staff chats and cleans up old projects.

The credential is a Compliance Access Key for the Compliance API, and its scopes make that commit dangerous. With `read:compliance_user_data`, the key can read every chat, file, project and session transcript in every organization that it covers, including content the primary owner has not seen. With `delete:compliance_user_data`, it can permanently delete chats, files, projects and code artifacts.

Such a key deserves the same handling as production database credentials. It belongs in a secrets manager, and never in source control or in the forwarder configuration of a SIEM (a security monitoring system). Console Admin API keys get the same treatment. The developer moves the key into the secrets manager before committing.